**Taking back a proposal**

Kenji wrote up a new Model Context Protocol (MCP) capability, then found that his prototype solved the wrong problem. He wants to stop the proposal cleanly so that reviewers spend no more time on it.

His document is a Specification Enhancement Proposal (SEP), and the status for this case is `withdrawn`. A SEP is withdrawn at its author's request, so the decision belongs to Kenji. Either he or the sponsor, the Maintainer or Core Maintainer acting for the sponsoring group, then sets the status to `withdrawn`.

This is an exception to the usual rule, under which authors do not edit `Status` or labels themselves and ask their sponsor instead. The status differs from `rejected`, which means that the Core Maintainers declined the SEP.